Four tools are available in a Claude marketplace connector that lets users learn about ARAG Home Rental insurance and request an indicative annual price. Their exact names are `get_rental_product_information`, `calculate_rental_price`, `get_arag_contact_details` and `record_ui_action`. All four belong to ARAG Spain Insurance Products, the connector that InfiniteWatch publishes and operates with ARAG's authorisation.